Two engineers at a ski resort share the Terraform code for a lift-status assistant built on Claude Platform. One of them worries that a fresh checkout on a new laptop could pull a newer provider release than the one their configuration was written for, in the middle of the busy season.

The worry is reasonable. The Anthropic Terraform provider is in beta, so its resource types and their arguments can change in ways that require edits to the configuration. It generally follows Semantic Versioning 2.0.0, but some backward-incompatible changes can arrive in a minor version too.

The remedy is to commit the Terraform lock file to the repository along with the configuration. With the lock file under version control, the team chooses when to take a new provider release, and can schedule the upgrade for a week when someone has time to adjust any resource types or arguments that changed.